A `TimeoutError` in the `stderr` field of a `code_execution_result` shows that a programmatic tool call, one made by Claude's code in the code execution container, went unanswered for about 4 minutes. The pending call raises the exception inside the running code. On models that support programmatic tool calling, such as `claude-opus-5-6`, Claude receives the error and typically retries the call. The Claude API feature requires `code_execution_20260120` or later.

```json
{
  "type": "code_execution_result",
  "stdout": "",
  "stderr": "TimeoutError: Calling tool ['query_database'] timed out (no response after 270s).",
  "return_code": 0,
  "content": []
}
```